**Q: I'm building an access report for Claude Design. What does the Compliance API log when someone is let into a project? I figured a whole group could be given edit rights too.**

A grant of access appears in `GET /v1/compliance/activities` as `design_project_member_added` (object `DesignProjectMemberAdded`). It carries `design_project_id` for the Claude Design project, `principal_id` and `principal_type` for the member who was added and their kind, and `role` for what they were granted: "viewer", "commenter", or "editor".

Groups are the exception to your assumption. A member whose `principal_type` is "compartment", meaning a named access group, is always view-only, so an access group doesn't get commenting or editing rights on the project.